A yacht charter broker keeps bookings in Salesforce and knows the system by a friendly vanity address. The developer must decide which hostname to register so that Claude's lookups are authenticated.

The token response decides. With an `oauth2_jwt_bearer` credential in the Claude Tag API (beta, for Claude Enterprise organizations only), Claude Tag trades a signed JSON Web Token for an access token. When the response includes an `instance_url`, as Salesforce's does, Claude Tag sends the access token only to that URL's host. The same rule covers any other service that returns the field.

Suppose the response names `https://charters.example.com`. Then `allowed_hosts`, the credential's list of hosts, must include `charters.example.com`. If the list holds only the vanity address, no request gets the token. The token endpoint's own host doesn't need listing.